A second-grade team leader types in a short standards label and wonders whether she will get back one standard or the whole group that sits under it.

With `find_standard_statement`, the Learning Commons Knowledge Graph tool that the `k12-lesson-plan-creation` skill (anthropics/k12-teacher-skills) uses to look up academic standards, the result depends on where the code sits in the hierarchy. The skill searches by code when the teacher or the source lesson names one:

```
find_standard_statement(code=<code>, academicSubject="<subject>")
```

A code search is a prefix match, so it returns the code itself and everything beneath it. A leaf code such as `3.NF.A.1` returns just that one standard. A parent code such as `2.OA` returns `2.OA` plus all `2.OA.*` standards, which is what the team leader's broader label would bring back.